Getting raw audio from a Zoom meeting inside a Docker container or on a headless Linux machine takes one package and one config file. The file is `~/.config/zoomus.conf`, and it contains:

```
[General]
system.audio.type=default
```

The package is `pulseaudio`. The partner-built Zoom plugin in anthropics/knowledge-work-plugins marks this PulseAudio setup as "required for raw audio" in the Dockerfile of its Meeting SDK Linux scenarios guide, and it lists the step again in its checklist for resilient bots.